Snippets have not been enough for a developer adding a question box to a ski-resort app. He wants a whole program that compiles, shows an answer arriving piece by piece, and can look up current information online, so he can compare it with his own half-working code.

The repository for Claude for Foundation Models, the beta Swift package connecting Claude to Apple's Foundation Models framework, contains one. At `https://github.com/anthropics/ClaudeForFoundationModels`, the folder `Examples/ClaudeExample` is a command-line target that can be run as it stands. It sends a chat turn and streams the reply to the terminal. Adding the `--search` flag turns on server-side web search for that turn, so he can run it once with the flag and once without.

The machine that runs it must be a macOS 27 host. macOS 27 and the required Xcode 27 are both in beta.